# Questions and answers: what a client controls in a Managed Agents workflow run

Dynamic workflows in Claude Managed Agents (beta) let an agent start a workflow run, which handles work with many pieces, such as hundreds of documents, across threads. A thread is an isolated event stream within the session.

**Can my application raise a run's parallelism?**
No. Workflow limits are set by the server and are not configurable. At present one run has no more than 64 threads working at once, and it holds off creating the next thread until one finishes. The API does not guarantee that the figure is 64.

**How long can a run last, and who decides?**
The default lifetime is 24 hours. The agent may assign a shorter one, but your code cannot set it. A run that exceeds its lifetime ends with `result.error.type: "timeout_error"`.

**Does pausing preserve the remaining time?**
Do not count on it. The lifetime might keep passing during a pause, such as one at the session budget, so a run left paused can still time out.

**Why is a phase name shortened in my dashboard?**
Run names and phase names are cut at 64 characters. Descriptions are cut at 256.

**Are there limits besides those on threads, lifetime and open runs?**
Yes, the server limits workflows in other ways as well. A run that has started and goes over one of these ends with `result.error.type: "unknown_error"`.

**How does `program_error` differ?**
`result.error.type: "program_error"` means that the workflow was found, after the start, to break a workflow rule that is not a limit. Both this ending and the `unknown_error` ending follow a `workflow_run.error` event.

**Does `workflow_run.error` always refer to an existing run?**
No. When the server refuses a workflow at the start, the event is sent and no run is created.